**Why do the todo-tracking samples use acceptEdits?**

*Beginner question: I see `acceptEdits` in Agent SDK todo-tracking code. Is that what switches on the todo list?*

It has nothing to do with enabling todos. The setting is a permission mode, written `permissionMode: "acceptEdits"` in the TypeScript Claude Agent SDK and `permission_mode="acceptEdits"` in Python. Those examples ask Claude to do real project work, such as creating a static website, and the mode approves the resulting file edits automatically. The todo tools are kept on by a different option in the same call, `CLAUDE_CODE_ENABLE_TODO_TOOLS`, needed on models other than Claude Opus 4.7, Claude Sonnet 4.6, Claude Haiku 4.5 and earlier ones:

```python
options = ClaudeAgentOptions(max_turns=15, permission_mode="acceptEdits", env={"CLAUDE_CODE_ENABLE_TODO_TOOLS": "1"})
```